**Worked example: two MCP servers for a self-hosted Claude Managed Agents deployment**

A team wants its agents to call tools on two Model Context Protocol (MCP) servers. One is `tools.example.com`, a public host. The other, `wiki.internal.example.com`, resolves to a private address and should receive agent tokens, the signed tokens that the server's agent identity feature issues.

```yaml
mcp:
  allowed_hostnames:
    - tools.example.com
    - wiki.internal.example.com
  private_hostnames:
    - wiki.internal.example.com
  max_result_bytes: 1048576

agent_identity:
  issuer: https://agents.example.com
  key_file: /etc/cma/signing-key.pem
  direct:
    audiences:
      - audience: https://wiki.internal.example.com
        urls:
          - https://wiki.internal.example.com/mcp
```

`mcp.allowed_hostnames` comes first because a server without it connects to no MCP server at all. Names match exactly. Both hosts appear alone here, which permits every port on them. To restrict the public host, the team would replace its entry with one `host:port` line per port, such as `tools.example.com:8443`. Keeping both forms for one host stops the server from starting.

The wiki host is repeated under `mcp.private_hostnames`, which marks the allowed hosts that may resolve to a private address. This setting has no environment variable.

`agent_identity.direct.audiences` is also available only in the file. Each entry describes a receiver that can get a token: `audience` is a URL, and `urls` holds the URL prefixes of that receiver's MCP servers.

The team sets `mcp.max_result_bytes` to `1048576`, so a session keeps at most 1 MiB of a single tool result and the server drops the remainder. The default is `8388608` (8 MiB) and the lowest accepted value is `1024`. Raising the setting past the default wouldn't admit larger responses, because the server refuses any response over 8 MiB.